**My understanding is that Claude can make a new file in SharePoint and also edit one that's already there. Is that right?**

Yes, provided that write tools are turned on in Claude's Microsoft 365 connector. Write tools are what let Claude act in Microsoft 365 in addition to reading and searching, and they cover both creating files and updating them. The same applies to OneDrive: Claude can create or update files there too. The feature is for Team and Enterprise accounts, and it becomes usable once a Microsoft Entra administrator has consented to the updated permission set and an admin has turned the tools on for the organization.